**What arguments does archiving need?**

*Cleaning up after a hackathon. I have the ID of a Claude Managed Agents agent we no longer use and tried `client.Beta.Agents.Archive(ctx, agent.ID)` in Go. It complains about missing arguments, but I have no options to set.*

The Anthropic Go SDK still expects a params struct as the third argument. With nothing to configure, pass it empty as `anthropic.BetaAgentArchiveParams{}`:

```go
_, err = client.Beta.Agents.Archive(ctx, agent.ID, anthropic.BetaAgentArchiveParams{})
if err != nil {
    panic(err)
}
```

So the full list is the context, the agent ID and the empty struct. Two values come back from `Archive`, a result and an error. The snippet discards the result with `_` and checks `err`, which must already be declared because the line uses `=`.